Nadia wants a small build-status panel beside her Claude Code conversation. She looked for a UI library to import and wondered how to hand the result to Claude Code.

A mod draws through the `ui.render` event, which fires whenever Claude Code is about to draw a render site such as a pane. The mod's hook returns an element tree: a description of what to draw, built from boxes, text, and controls nested inside one another. The elements come from `$.ui.resolve(e)`. Each is a function that takes props, and nested elements and strings go in `children`. Inside the JavaScript hook:

```javascript
const { Box, Text } = $.ui.resolve(e)
return Box({
  flexDirection: 'row',
  columnGap: 2,
  children: [
    Text({ children: ['Build:'] }),
    Text({ children: ['passing'] }),
  ],
})
```

If Nadia prefers JSX, a `.tsx` or `.jsx` module allows it, provided she first destructures the elements from `$.ui.resolve(e)`.